**I ran an older month through the per-project cost report and nearly everything came back unassigned. Recent months look fine. Why?**

That month probably predates reporting by project in your organization. The Usage and Cost Analytics API lists most usage from before project reporting was available to you under no project, which appears as a `null` project. Recent months will have some unassigned cost too: part of the cost of each claude.ai Research run is also reported with no project. Those two are examples, not the complete list of what lands there. Decide how to handle this unassigned cost before charging anyone back. Grouping by project is in beta and limited to Claude Enterprise organizations with access to project tags.